Handing the whole tool-call loop over to the SDK takes two calls in Go with the Claude API. The first sets up the beta tool runner from a list of tools and the request parameters, which here select `anthropic.ModelClaudeOpus5_6` with `MaxTokens` of 1024. The second drives the conversation and gives back the last message along with an error to check. These calls are `client.Beta.Messages.NewToolRunner` and `runner.RunToCompletion(ctx)`. The example assumes an existing `client`, a context `ctx` and a runnable tool named `searchDocuments`.

```go
params := anthropic.BetaToolRunnerParams{
	BetaMessageNewParams: anthropic.BetaMessageNewParams{
		Model:     anthropic.ModelClaudeOpus5_6,
		MaxTokens: 1024,
		Messages: []anthropic.BetaMessageParam{
			anthropic.NewBetaUserMessage(anthropic.NewBetaTextBlock(
				"Find documents about coastal fog",
			)),
		},
	},
}
runner := client.Beta.Messages.NewToolRunner([]anthropic.BetaTool{searchDocuments}, params)

finalMessage, err := runner.RunToCompletion(ctx)
if err != nil {
	log.Fatal(err)
}
fmt.Println(finalMessage)
```